**Microphone and speaker methods on Stream (Zoom Video SDK for Web)**

`getMicList()` and `getSpeakerList()` return the microphones and speakers as `MediaDevice[]`. `getActiveMicrophone()` and `getActiveSpeaker()` return the ID of the active device as a string. `switchMicrophone(micId)` and `switchSpeaker(speakerId)` change devices and return `ExecutedResult`. All six belong to `Stream`, the object that handles media operations in the Zoom Video SDK for Web.

```typescript
const mics = stream.getMicList();         // MediaDevice[]
const speakers = stream.getSpeakerList(); // MediaDevice[]
stream.switchMicrophone(micId);
stream.switchSpeaker(speakerId);
```